**Model Improvement in Claude's Privacy Settings**

Model Improvement is the setting through which users of Claude's consumer plans (Free, Pro and Max) decide whether Anthropic may use their chats or coding sessions to improve Claude through model training. It is found in Privacy Settings, at claude.ai/settings/data-privacy-controls. The choice is not permanent, because users can change their privacy settings for model training at any time.